**Q: Getting a 404 on `/v1/organizations/webhooks`. Wrong URL?**

Probably not. Check your headers first. Listing organization webhook endpoints is a beta feature of the Claude API, and every request to `GET /v1/organizations/webhooks` must carry this header:

```
anthropic-beta: webhooks-2026-10-07
```

Leave it out and the API answers `404`, exactly as if the endpoint did not exist, so a missing header looks just like a mistyped path. If the header is present and you still get `404`, the other known cause is that Anthropic has not yet turned organization webhook endpoints on for your organization. Those requests return `404` as well.